**Is the IPGeolocation.io plugin in the Claude marketplace made by the company itself, or is it a third-party wrapper?**

According to its listing, it comes from the company. The IPGeolocation.io MCP Server is described in the Claude marketplace on claude.com as the official MCP server from ipgeolocation.io. It appears there among the plugins, and its page has an "Add to Claude" link for adding it to Claude. The listing summarizes the server as the "Official MCP server for IP geolocation, IP security, abuse contacts, ASN, timezone, astronomy, and user-agent parsing."